A research-summary service is about to launch. In staging it never failed, although it sometimes rewrites earlier turns, so the developer left the API's handling of changed history at whatever happens by default.

The relevant field is `prefix_mismatch_behavior`. It governs Claude's preserved-thinking prefix check, which tests whether the conversation before a replayed `thinking` block is unchanged. Defaults differ by model and by surface. Unset, the field can mean that the check is only recorded, as `thinking_mismatch_allowed`, and a later request can get a 400 instead.

In production, the developer should set it explicitly: `"error"` makes edits fail loudly, and `"drop_block"`, which needs `adaptive` thinking, drops the affected blocks. Then they monitor the 400s or the response's `input_transformations` entries. Those entries appear only with the beta `thinking-binding-controls-2026-08-01`; without it, drops are silent.